**Q: A `helm upgrade` of our Claude Enterprise MCP tunnel failed. Uninstall and reinstall to rerun setup? And what if nothing failed, but a fix tells me to run setup with our own CA?**

Leave the release installed in both situations. After a failed upgrade, run the same `helm upgrade` again. Uninstalling is for a failed first install, where the history shows only a failed revision 1.

When neither the first install nor an upgrade failed, apply the change to the installed release. With your own certificate authority (CA), you need an extra flag to run setup, placed after the values file:

```bash
-f values.yaml --set setup.force=true
```

Keep the `mcp-tunnel` Secret throughout, since it can hold a CA already on the tunnel.